Claude Tag and Claude Managed Agents are the two starting points that Claude Academy's collection on human-agent teams offers. With Claude Tag, which is added to a Slack channel and given tasks by message, an organization builds a human-agent team. With Claude Managed Agents, a suite of APIs for production-ready agents, developers build their own multiplayer agent and define its tools, environments and success criteria.